**Q: Does the redesigned Code tab exist for third-party Claude Desktop deployments, and is anything missing from it?**

It arrived with Claude Desktop v3.1623.0 on 2026-10-20. Third-party (3P) deployments received the New session page with saved environments (folders and SSH hosts), the session rail of cards beside the conversation, sidebar grouping by environment, and the pickers under the message box.

Four things stayed unavailable in third-party deployments as of that release: Anthropic-hosted cloud environments, Remote Control, voice input, and worktrees for extra folders. A user there who saves an environment is therefore choosing among folders and SSH hosts, not cloud environments or Remote Control machines.